**`createRenderer` and `IZoomSDKRenderer::subscribe`**

`createRenderer(&videoHelper, videoSource)` fills an `IZoomSDKRenderer*` and attaches a renderer delegate, the object that receives frames. It is the second of three raw video steps in the zoom-meeting-sdk-windows skill of the Zoom plugin, written for the Zoom Meeting SDK for Windows. Raw recording is started before it. Afterward the renderer's resolution is set to `ZoomSDKResolution_720P` and `subscribe` is called with a participant's `uint32_t` user ID and `RAW_DATA_TYPE_VIDEO`. Each step includes a check against `SDKERR_SUCCESS`.

```cpp
IZoomSDKRenderer* videoHelper = nullptr;
ZoomSDKRendererDelegate* videoSource = new ZoomSDKRendererDelegate();

SDKError err = createRenderer(&videoHelper, videoSource);
if (err != SDKERR_SUCCESS || !videoHelper) return false;

videoHelper->setRawDataResolution(ZoomSDKResolution_720P);
err = videoHelper->subscribe(userId, RAW_DATA_TYPE_VIDEO);
if (err != SDKERR_SUCCESS) return false;
```